Under the `between_tools` thinking type on the Claude API, Claude Sonnet 5.5 does not think before it responds, yet the response can still hold `thinking` blocks. They carry progress updates, which are the short notes that the model writes between tool calls, in the form of summary text. Handle them simply: when you return the turn, include those blocks exactly as received.

```json
"thinking": {"type": "between_tools"}
```